**Two reasons to skip the default workspace**

The default workspace isn't always the right place to turn on 30-day retention in the Claude Console. Some apps let people sign in with a Claude Console account without selecting a workspace, and their requests fall back to the default one, where 30-day retention would cover them too. Enable it in a different workspace to avoid retaining those requests. Do the same if the Console reports that the default workspace's retention is managed at the organization level.